# Code review: a history cleaner that damages encrypted results

This Python helper, written without an SDK, tidies stored block dictionaries before they are sent to the beta Messages API of the Claude API (`POST /v1/messages`).

```python
def tidy(block):
    c = block["content"]
    if block["type"] == "advisor_tool_result":
        key = "text" if "text" in c else "encrypted_content"
        c[key] = c[key].strip()[:2000]
    elif block["type"] == "code_execution_tool_result":
        print(c["stdout"])
    return block
```

**Comment 1: truncation.** The `encrypted_content` string of an `advisor_redacted_result` is an opaque blob that a prior response produced, and it has to be round-tripped verbatim. Stripping or slicing it breaks that rule. Return this variant untouched.

**Comment 2: a missing advisor branch.** The `content` of an `advisor_tool_result` has three shapes. An `advisor_result` has `text` and an optional `stop_reason`. An `advisor_redacted_result` has `encrypted_content` and an optional `stop_reason`. An `advisor_tool_result_error` has neither text field, so `c[key]` raises a `KeyError` on it. Branch on `c["type"]`. The outer block must keep `content` and `tool_use_id`; `cache_control` is optional.

**Comment 3: `stdout` is not always present.** A plain `code_execution_result` has `stdout`, `stderr`, a numeric `return_code`, and a `content` array of `code_execution_output` entries that each have a `file_id`. An `encrypted_code_execution_result` is the output and exit code of Python code that Claude ran with the code execution tool, sent back in a later request with standard output in encrypted form. It replaces `stdout` with `encrypted_stdout` and keeps `stderr`, `return_code` and the `content` array.

**Suggested revision:**

```python
def tidy(block):
    c = block["content"]
    if c["type"] == "advisor_result":
        c["text"] = c["text"].strip()
    elif c["type"] == "code_execution_result":
        print(c["stdout"])
    return block
```